# Self-check: server-side fallback exercises with answers

These exercises cover server-side fallback, the beta in which the Claude API retries a refused request on another model. It is also in beta on Claude Models on Google Cloud (Anthropic managed). Assume `server-side-fallback-2026-07-01` throughout.

**1. A request sends the beta and the body below (messages omitted). A safety classifier refuses it. What happens?**

```json
{
  "model": "claude-fable-5-2",
  "max_tokens": 1024
}
```

The refusal comes back with no retry. The body lacks `fallbacks`, and the beta by itself changes nothing. Checking for that field is a quick first step whenever an expected fallback is missing.

**2. The field is present, but the request failed for a reason other than a classifier refusal. Does another model run?**

No. A safety classifier's refusal is the sole trigger.

**3. A `fallbacks` list has four entries, and one of them sets `system`. What is wrong?**

Two things, each a 400 error. A list holds one to three entries, and an entry accepts only `model`, `max_tokens`, `thinking`, `output_config` and `speed`.

**4. Which troubleshooting category does exercise 3 belong to?**

Errors on the `fallbacks` field. The two categories beside it are requests that didn't fall back, as in exercise 1, and responses from an unexpected model.

**5. The corrected request is streamed. What can the client do for the reader?**

It can show the text as it comes in, mark the spot where a second model picked up the answer, and work out which model answered.